The TwinMind connector for Claude provides four tools: `fetch`, `search`, `summary_search` and `todo_search`. TwinMind is an AI meeting memory app, and its Claude marketplace listing says the connector lets Claude search meeting notes and summaries, retrieve tasks and action items, and pull complete summaries and transcripts.